# Questions and answers: what is mandatory in a synchronous hook result?

These answers describe `SyncHookJSONOutput`, the synchronous hook return type of the TypeScript Agent SDK.

**Which top-level fields must be set?** None. `continue` and `suppressOutput` are optional booleans; `stopReason`, `systemMessage`, `terminalSequence` and `reason` are optional strings; `decision` optionally holds `"approve"` or `"block"`; and `hookSpecificOutput` can be omitted too.

**What changes once `hookSpecificOutput` is included?** It needs `hookEventName`. The object is a union, and the event name selects the member, fixing which other fields are allowed.

**Does a worktree hook need more than the event name?** Yes, `WorktreeCreate` requires a `worktreePath` string. By contrast, the `watchPaths` string array of `CwdChanged` and `FileChanged` is optional.

**What can elicitation hooks return?** `Elicitation` and `ElicitationResult` share one set of optional fields: `action`, which is `"accept"`, `"decline"` or `"cancel"`, and `content`, typed `Record<string, unknown>`.

```typescript
return {
  hookSpecificOutput: {
    hookEventName: "Elicitation",
    action: "accept",
    content: { branch: "main" },
  },
};
```

**Is anything required after a model change?** A `PostModelSwitch` result needs only `hookEventName`. If it includes `additionalContext`, that text is delivered to the model with the next request the newly selected model serves.

**Are the two fields named `decision` the same?** No. The top-level one is an optional string. The one inside a `PermissionRequest` hook's `hookSpecificOutput` is a required object whose `behavior` is `"allow"` or `"deny"`.